**Q: Is there anything in Anthropic's legal plugins for handling invention disclosures as they come in?**

Yes. The ip-legal plugin, also called the IP Counsel plugin, in Anthropic's GitHub repository anthropics/claude-for-legal includes a skill named `invention-intake`. You invoke it as `/ip-legal:invention-intake`. Its job is triage: it gives an incoming invention disclosure a first-pass screen and sorts it into one of three paths. The disclosure either goes forward to a prior-art search and patent counsel review, gets investigated further, or is declined. The screen is an early sorting step, and the skill is explicit that it is not a patentability opinion.